Tracing one family through parish records is weeks of work, and a genealogy app's users return to it in short visits. Before rewriting the backend, the developer wants to know what has to stay the same for the research to pick up where it stopped.

With the Claude API memory tool, available on Claude 4 and later models, Claude stores what it learns in files under `/memories` as it works and reads them back in later conversations to continue. Two things carry that continuity. The later conversation must send the same `tools` entry:

```json
{"type": "memory_20250818", "name": "memory"}
```

And the application's handler, the code that runs Claude's file requests, must serve the same store. Memory lives entirely in the application, so a rewritten backend that points at a new, empty store gives Claude none of the earlier findings to read.